**Q: Our CLAUDE.md lists blue as the primary color, but I want one Claude Code artifact in green. Do I need to edit that file temporarily?**

Leave the file alone and ask for green in your prompt. For the visual design of an artifact, the web page that Claude Code publishes to claude.ai, there are three levels of precedence. Your prompt ranks highest, your project's design system (the colors, fonts, and spacing recorded in CLAUDE.md or a theme file) comes next, and Claude's own choices rank last. In your case the prompt's green beats the recorded blue. On a page where the prompt says nothing about color, the blue from your design system beats whatever palette Claude would have picked.